To post "what changed today" in a team chat, a developer at a coworking-space operator saves the list of Claude Enterprise plugins every hour and compares snapshots. The comparison shows differences but not who caused them.

The Plugins API emits events, and they are queried through the Compliance API Activity Feed. Writes made through the Plugins API are attributed to the API key as an `api_actor` carrying its `apikey_` ID. Useful events for her digest include `claude_plugin_created`, `claude_plugin_version_created`, `claude_plugin_served_version_updated`, `claude_plugin_deleted`, and `plugin_installation_preference_updated`.

A write that changes no field or setting records nothing. The feed also does not replace her snapshots entirely. A plugin removed by a Git synchronization, by deleting its marketplace, or by deleting a member's account or the organization emits no per-plugin event. She should still re-list the full inventory periodically with `GET /v1/organizations/plugins` to catch those removals.